Structured scoring with cited rationale, applied across E-E-A-T, Page Quality, and Needs Met ratings, is what one Claude marketplace plugin describes as its way of assessing content. All three of those come from Google's Search Quality Rater Guidelines, the benchmark against which the content is evaluated. The plugin that pairs these ratings with scores and cited reasons is Search Quality Rater, made by Devkind.